**Q: I've sent a question to Zoom AI Companion from my Windows Meeting SDK app. Where does the reply show up, and what can I read from it?**

Answers to AI Query questions arrive in the `onReceiveQueryAnswer(IMeetingAICompanionQueryItem*)` callback of your `IMeetingAICompanionQueryHelperEvent` subclass. The item gives you the query ID, the question, the answer and a timestamp of type `time_t`.

```cpp
void onReceiveQueryAnswer(IMeetingAICompanionQueryItem* pQueryItem) override {
    if (pQueryItem) {
        const zchar_t* queryId = pQueryItem->GetQueryID();
        const zchar_t* question = pQueryItem->GetQustionContent();
        const zchar_t* answer = pQueryItem->GetAnswerContent();
        time_t timestamp = pQueryItem->GetTimeStamp();
    }
}
```

Watch the spelling of the question getter. The Windows AI Companion example in the partner-built Zoom plugin (anthropics/knowledge-work-plugins) writes it as `GetQustionContent()`, with no "e" after "Qu".